`each tool_use must have a single result`, a 400 error in the Claude Messages API, points to two results for one call with no response from Claude between them. When the older one is an async call's first running result (`status: "running"`), the fix depends on the newer one. If the newer result is final, replace the two results with it alone. If it is running too, remove it and send its output after Claude's next response.